**Worked Example: Correcting a Draft Synopsis**

Suppose a writer is drafting a hypothetical drug protocol with the NIH/FDA template from Anthropic's clinical-trial-protocol skill in the anthropics/healthcare repository. The template consists of a Statement of Compliance and 11 numbered sections, from 1 Protocol Summary through 11 References. The Synopsis table is Section 1.1, and a colleague finds five problems in the draft of it.

*The Study Description runs to a full page and walks through every visit.* The template wants only a few sentences, including a brief statement of the study hypothesis. The writer moves the visit schematic to Section 1.2 Schema and the assessment schedule to Section 1.3 Schedule of Activities.

*Study Population gives only a sample size.* The field also calls for gender, age, demographic group, general health status and geographic location, so the writer adds those five items.

*The sites field lists every facility in detail.* The template asks for a brief description with the general number of sites only, plus an indication of whether the study is intended to include sites outside the United States.

*Phase is blank.* The entry is 2, 3 or N/A, and phase applies to drugs and biologics. Because this is a drug trial, the writer enters the planned phase.

*The intervention field names the drug and nothing else.* A drug or biologic needs its dose and route of administration. Had the study tested a device, the writer would instead describe each important component, ingredient and property and the principle of operation.

The skill's README warns that its output is a preliminary protocol and does not constitute official FDA or Institutional Review Board (IRB) determination or approval.